**Startup sequence for a Java command-line tool that traces its Claude API calls**

OpenTelemetry records each unit of work as a span. A short-lived Java program that uses the Anthropic Java SDK can print those spans to the console by running five steps in order.

1. **Build the tracer provider**, the object that spans are created from. For console output, wrap a `LoggingSpanExporter` in a `SimpleSpanProcessor` and attach it with `.addSpanProcessor(...)`.
2. **Add a propagator**, the component that writes trace context into request headers. An `OpenTelemetrySdk` built in code starts with none, so the W3C trace context propagator has to be set explicitly.
3. **Register globally** with `.buildAndRegisterGlobal()`. This must finish before the first call that you want traced.
4. **Create the client.** With a global registration, a plain `AnthropicOkHttpClient.fromEnv()` is enough.
5. **Make the calls, then close the provider** with `tracerProvider.close()`.

```java
var tracerProvider = SdkTracerProvider.builder()
    .addSpanProcessor(SimpleSpanProcessor.create(LoggingSpanExporter.create()))
    .build();
OpenTelemetrySdk.builder()
    .setTracerProvider(tracerProvider)
    .setPropagators(ContextPropagators.create(W3CTraceContextPropagator.getInstance()))
    .buildAndRegisterGlobal();

var client = AnthropicOkHttpClient.fromEnv();
// ... make calls ...
tracerProvider.close();
```

Step 4 has a second effect. The Anthropic Java SDK reads its OpenTelemetry environment variables only for clients built with `fromEnv()`, so this client responds to whatever the shell exports. The environment does not have the final say, though. Three Java system properties take precedence over it: `anthropic.openTelemetry`, `anthropic.openTelemetryTracesContentMode` and `anthropic.openTelemetryTracesMaxContentBytes`. When the tool ignores an exported variable, check whether its launch script sets one of them.